**Q: I see `per-turn-control-2026-07-01` in our proxy logs from Claude Desktop. We're on Microsoft Foundry, where I thought tool search and the betas were off. Is this a bug?**

It's expected. In Claude Desktop 19.28495.1 or later, sessions on newer models such as Claude Sonnet 5.5 send `per-turn-control-2026-07-01` in the `anthropic-beta` header unless `toolSearchEnabled` is `false`.

For Claude Desktop on 3P (third-party deployments), this holds on most LLM gateway deployments and also on deployments where MCP tool search, the on-demand loading of MCP tool schemas, is off by default. Microsoft Foundry is one of those. Leaving the key unset therefore doesn't stop the value. Your proxy or provider should accept it, or you can set `toolSearchEnabled` explicitly to `false`.